Should the new prompt for a car-maintenance reminder writer be rolled back? Its eval score came in well below the last round's, but the developer remembers the terminal filling with timeout messages during the run.

Eval hill-climbing (`/claude-api hillclimb`), the loop of changing a Claude-powered app and re-running a fixed eval, keeps the evidence needed to decide. Each round's infrastructure health is in `errors.jsonl`, which records retries, timeouts and served-model mismatches (responses served by a different model than intended).

The developer compares this round's error profile with that of the baseline, the run before any changes. A round whose profile differs grossly from the baseline's is not a comparable data point, so it is voided and rerun. If the baseline had almost no timeouts and this round had dozens, the keep-or-revert decision waits for the rerun.